**`user.custom_tool_result` (Managed Agents on Amazon Bedrock, beta)**

`user.custom_tool_result` is the Send Events entry that returns a custom tool's result to a Managed Agents session on Amazon Bedrock. Its `custom_tool_use_id`, 1 to 128 characters long, is the id of the `agent.custom_tool_use` event being answered. The `content` field is optional, and so is `is_error`, which says whether the tool execution resulted in an error. The id can also be listed in `stop_reason.event_ids` of a `session.status_idle` event, but that event can come much later, or never.

```json
{
  "events": [
    {
      "type": "user.custom_tool_result",
      "custom_tool_use_id": "<id of the agent.custom_tool_use event>",
      "is_error": true
    }
  ]
}
```